**Worked example: confirming a pause with the Python SDK on a self-hosted Claude Managed Agents server**

An operator has sent an HTTP pause request for `agent_local_011CYm1BLqPXpQRk5khsSXrs` to interrupt its sessions. The reply showed `status.type` as `pausing`, with a `paused_reason` of type `manual`, a `paused_by` of `{"type": "api_actor", "api_key_id": "server"}` and a `paused_at` timestamp. To see whether the pause has taken hold, she runs this Python code:

```python
client = Anthropic()

agent = client.beta.agents.retrieve("agent_local_011CYm1BLqPXpQRk5khsSXrs")
print(agent.to_dict().get("status"))

for session in client.beta.sessions.list(agent_id=agent.id, include_archived=True):
    print(session.id, session.environment_id, session.status)
```

She repeats it until the agent's `status.type` prints as `paused`, which normally takes no more than 30 seconds.

The loop lists the agent's sessions, archived ones included. Its completeness depends on the credential: only an administrator sees every session. For sessions that haven't ended, `status` now holds an object like the agent's status in place of a string. This Python example reads it safely, whereas the C#, Java, PHP, Ruby and Rust SDKs can throw an error on that field (named `Status` in C# and Go).

With `paused` on screen, she turns to the infrastructure. The status reflects the server's records of the agent's own sessions and nothing more, so she checks which containers or pods are still up. A sandbox can survive past `paused` if its session was terminated, archived or deleted, if its worker lost contact with the server, or if someone force-stopped its work item, an action that code inside the sandbox can take.